**Get Per-User Token Usage (Claude API)**

Get Per-User Token Usage is the Claude API endpoint below. Given a date range, it reports how many tokens each user consumed and ranks the users by a token metric that the caller selects. It is meant for finding the heaviest token consumers in an organization. Only organizations on a Claude Enterprise plan can call it, and the API key must carry the `read:analytics` scope. The endpoint is marked legacy, and new integrations should use `GET /v1/organizations/analytics/usage`.

```
GET /v1/organizations/analytics/user_usage_report
```